The 409 Conflict that Delete project returns for a blocking session leaves the project untouched. In the Compliance API for Claude Enterprise, when a project in claude.ai's new projects experience has a session that blocks the delete, the call removes nothing at all. Two other failures give no such assurance: a 429, or a 503 that carries no error code, can be sent after some of the project's sessions have already been deleted for good.